The Claude Code extension for VS Code lets Claude act on your project as well as answer questions about it. Claude can read existing files, create new ones, and edit what is already there. It can also run commands. You ask for any of this in the chat panel that the extension adds beside your files.